**I maintain our throttling code: which 5.x models count against the same limit?**

*Our limiter has one bucket per model family, so one for Fable and one for Mythos. Do the 5.2 models just drop into those?*

That works for Mythos and not for Fable. Claude Mythos 5.2 joins the single combined rate limit that also covers Claude Mythos 5.1 and Claude Mythos 5, so one Mythos bucket is accurate. Claude Fable 5.2 has a rate limit all to itself. Claude Fable 5.1 and Claude Fable 5 share a combined limit, and Claude Fable 5.2 is not part of it. Your limiter therefore needs these buckets:

- Claude Fable 5.2
- Claude Fable 5.1 and Claude Fable 5
- Claude Mythos 5.2, Claude Mythos 5.1 and Claude Mythos 5